# Tracing one code execution: fifty endpoint checks

Suppose an operations team asks Claude Opus 5.6, through the Messages API, which of 50 service endpoints are unhealthy. Programmatic tool calling is enabled, meaning that Claude can write code that calls the team's health-check tool from a code execution container. This requires the code execution tool at version `code_execution_20260120` or later.

**Claude writes a script.** The health-check tool is presented to the model as a callable Python function. Claude is trained on large amounts of code, and this presentation puts that strength to use. Going through the 50 endpoints is a loop. Fetching details only for the failing ones is a conditional. Passing one result into the next call is a chained call. All three are ordinary Python control flow, where direct tool use would need a series of round trips through the model.

**The script runs.** The application answers each tool call, and the script moves on to the next one. Between the calls inside this one code execution, the model is not sampled again, and that is where the latency saving comes from.

**The script reduces the data.** Code can drop the healthy endpoints, aggregate the failures, or write the full set of results to a file. The 50 raw results are not added to the context window.

**Claude reads the outcome.** Only the script's final output, here a short list of unhealthy endpoints, enters the context window for Claude to reason over.

The gain depends on workload shape. If each call depended on Claude reasoning about the previous result, the script could not skip the model round trip.